ARN-based IAM policies on Claude Platform on AWS support a layout in which every customer gets its own workspace. A policy names a workspace's Amazon Resource Name (ARN), and such policies can limit each IAM principal to a single customer's workspace. The limit isn't complete in the Claude Console: a session there covers the whole organization, and some pages bypass IAM checks.